**`"omitted"`, `"updates"`, `"summarized"`: which `thinking.display` value gets me Claude Fable 5.1's between-tool notes?**

Either of the last two. Claude Fable 5.1's short notes between tool calls, covering what it just found and what it is doing next, arrive as progress-update `thinking` blocks. The `thinking.display` setting determines whether those blocks contain text:

- `"omitted"` is the default, and the blocks come back empty.
- `"updates"` returns the notes. It is in beta and needs the `thinking-display-updates-2026-08-18` header. Render each non-empty `thinking` block as a status line.
- `"summarized"` returns the notes together with summarized reasoning.

A client left on the default isn't requesting the notes, so the model's updates might simply never reach its users.